**Access token died after an archive. Did we lose the customer?**

*Newbie here. We have a Linked billing customer without a refresh token. Someone archived the app's earlier default workspace too soon, and minutes later that customer's access token quit working. Are they unlinked?*

They're still linked. The default workspace is where requests with a customer's own access token run, and when it's archived early, the access token of a customer without a refresh token stops working within a few minutes. The connection itself remains, including after you choose a new default workspace.

Choose that workspace, then have the customer approve again: send them through the same approval as the first time, use their existing user profile, and don't unlink them. Customers who had refresh tokens must link again instead. Linked billing is in beta.